**Design note: conversation state in an application that calls Claude on Amazon Bedrock**

**Decision.** The Python application owns the conversation history. It keeps a list named `messages` for each conversation and passes that entire list to the Bedrock `converse` call on every follow-up request.

**Reason.** Claude needs earlier turns in order to interpret later ones, and they have to arrive in the request. Calls to Claude through Bedrock are independent of one another, with no messages stored between them, so context survives only if our code maintains the list manually and resends it.

**Data format.** We store history in the shape that `converse` accepts, so the list can be sent as it is. Every entry is a dictionary with two keys: `role`, which is either "user" or "assistant", and `content`, which is a list of blocks. Even a single sentence goes inside a list, as a block with a `text` key. After two complete turns, a stored conversation looks like this:

```python
messages = [
    {"role": "user", "content": [{"text": "What's 1 + 1?"}]},
    {"role": "assistant", "content": [{"text": "1 + 1 is 2."}]},
    {"role": "user", "content": [{"text": "And 3 more?"}]},
    {"role": "assistant", "content": [{"text": "3 + 2 is 5"}]},
]
```

**Invariant.** Roles alternate down the list: user, assistant, user, assistant. This ordering is required by the API, and it also reflects the natural flow of a conversation. No code path may append two user messages in a row or two assistant messages in a row, so Claude's answer is added to the list before the next user message is.